The payments deploy has just failed, and Lena, the release manager, wants a colleague to look into it with Claude Code on the build machine. Her usual method is a chat message listing the server, its unusual port, the directory and a sentence to paste.

One Claude Desktop SSH link carries all four. This kind of link opens Desktop's page for starting a new session on an SSH host, and it requires Claude Desktop v2.110.0 or later:

```text
claude://code/new?ssh_host=build.example.com&ssh_port=2222&ssh_folder=/srv/payments&q=Investigate%20the%20failed%20deploy
```

Here `ssh_host` names `build.example.com`, `ssh_port` sets port 2222, and `ssh_folder` names `/srv/payments`. The `q` parameter prefills the prompt "Investigate the failed deploy", with spaces encoded as `%20`. Desktop asks her colleague to confirm before selecting the connection, and it leaves the prompt unsent.